Wei is debugging a Model Context Protocol (MCP) client at a publishing house. The company's login system has handed his client a second token after sign-in, and his first instinct is to send it straight to the server that holds the data.

The flow in SEP-990, a Final MCP proposal created on 2025-06-04, has one more step in between. The token is an ID-JAG, which the enterprise identity provider (IdP) issues in exchange for the user's ID Token after evaluating policy. The MCP client sends a token request with the ID-JAG to the MCP authorization server. That server validates the ID-JAG and returns an MCP access token, which is what the client uses when calling the MCP resource server.

The profile is opt-in for MCP clients. SEP-990 records the design as accepted, so Wei should check the current MCP specification and changelog for requirements.